**Q: I pipe messages into `claude -p` with `--input-format stream-json`, and near the end my mod's calls fail with `the host has ended its input`. I added a retry and it changed nothing. Why?**

That reason means the run is ending and takes no more input, so every retry returns the same reason. One cause matches your setup: stdin closed on a run started with `--input-format stream-json`. In an Agent SDK session, it appears when, for example, the SDK application ends its streaming input.

Remove the retry and have your Claude Code mod stop making the refused call once it sees this reason. Since you start the run yourself, next time keep that input open until the mod has no more calls to make.